**Timeline: The Stages of tl;dv's Development with Claude**

The Claude case study on tl;dv, a meeting intelligence platform, recounts the company's history in the order below. Only the first stage is tied to a year.

**After the 2020 remote work boom.** tl;dv emerged to meet a growing need for efficient management of virtual meetings. It began with automated recording, transcription and summarization of video meetings.

**The difficulty.** Delivering insights to users quickly, accurately and in actionable form proved challenging, and tl;dv turned to Claude to power its next generation of meeting intelligence.

**The immediate effect.** Summaries were generated 50% faster, according to the case study. It reports that the shorter "time to aha moment", with users reaching key meeting insights sooner, significantly boosted customer satisfaction.

**New features.** Using Claude, tl;dv created an automated system for sales playbook monitoring, described in the case study as a first of its kind. It analyzes sales calls against sales methodologies, whether defined ones like MEDDIC or custom ones.

**Business impact.** The case study reports that revenue rose 500%, new customer sign-ups grew 300%, and monthly customer churn, the loss of existing customers, fell by 20-30%.

**Looking ahead.** When the case study was written, tl;dv was looking forward to Claude's expanding capabilities, particularly longer context windows, which increase how much material the model can take in at one time. The aim was more comprehensive multi-meeting analysis, moving from 30 meetings analyzed at once to hundreds.